`allowManagedHooksOnly: true` in Claude Code managed settings reaches further than users' own hooks in Claude Desktop on 3P. It also stops the hooks of the plugins that Claude Desktop delivers, even plugins from a marketplace whose `installationPreference` is `"required"`. Two kinds of hooks keep running: those written under the `hooks` key of the managed settings themselves, and those of a plugin that the same managed settings install and turn on. A hook is an action that runs at a set point in a session.